**Q: How do I request one particular subagent instead of leaving the choice to Claude?**

Mention it by name in your prompt. In a Claude Agent SDK application, Claude ordinarily chooses subagents on its own by comparing the task with each subagent's `description`. Explicit invocation is the alternative: you write the subagent's name into the prompt text that you pass to `query()`. For a subagent named `code-reviewer`, the prompt looks like this:

```text
"Use the code-reviewer agent to check the authentication module"
```

For a subagent you defined in code, the name to use is its key in the `agents` option, which works the same way in the Python and TypeScript SDKs.